"Which latency metric matters most?" is the question through which `/claude-api latency-optimize` picks between TTLT and TTFT for a Claude application. TTLT, time to last token, runs until the full task is finished. TTFT, time to first output, runs until the first text or tool call appears, after any thinking. The choice follows how the user experiences the wait. TTFT is best when someone watches the output stream, and it means little in an app that doesn't stream until streaming is added.